**I added a `modelOverrides` mapping on Microsoft Foundry, but Claude Code still shows my deployment name. Did I misconfigure it?**

*A colleague said the mapping makes the picker display the real model name.*

That mapping doesn't affect the label on Microsoft Foundry. Deployment names there are user-defined, so Claude Code never recognizes a pinned model ID on Foundry, whether or not `modelOverrides` maps a model to it. The row in the `/model` picker shows the deployment name by default.

To display something else, set the name yourself with the pinned model's `_NAME` companion variable, which takes effect on Foundry. For a pinned Opus model, that variable is `ANTHROPIC_DEFAULT_OPUS_MODEL_NAME`.